**Q: I'm new to this and a little confused. An older tutorial tells me to install `claude-code-sdk` for Python and import `claude_code_sdk`. Are those names still right?**

Those are the names from before the Claude Code SDK was renamed to the Claude Agent SDK. Two names changed for Python. The package you install with pip went from `claude-code-sdk` to `claude-agent-sdk`, and the module you import went from `claude_code_sdk` to `claude_agent_sdk`. Note the spelling difference: hyphens for the package, underscores for the import.

```bash
pip install claude-agent-sdk
```

```python
from claude_agent_sdk import query, ClaudeAgentOptions
```

If the tutorial also uses `ClaudeCodeOptions`, write `ClaudeAgentOptions` instead, because that type was renamed as well.